**Decision guide: picking a `max_tokens` value for the advisor tool**

The advisor tool (`advisor_20260301`, beta, header `advisor-tool-2026-03-01`) lets an executor model on the Claude Messages API consult a stronger advisor model. The `max_tokens` field on its tool definition limits how much the advisor can write per call.

*Which values are legal?* The floor is 1024. Anything higher than the advisor model's own output cap is rejected with a 400 error. Each advisor call gets the full cap; several calls in one request do not draw on a common pool.

*Where should you start?* Begin at 2048. Anthropic measured three configurations on a hard reasoning benchmark, with n = 40 for each:

| `max_tokens` | Mean advisor output tokens | Calls truncated |
| --- | --- | --- |
| unset | ~4,200 to 5,900 | n/a |
| 2048 | ~630 to 840 | ~0% |
| 1024 | ~370 to 480 | ~10% |

The 2048 setting shrank output about 7x with no detectable drop in quality. Going down to 1024 brought about a 10x reduction, at the price of truncating around one call in ten.

*How far do these numbers generalize?* Treat them as a guide to the savings ratio. They are not a universal baseline, since hard reasoning draws much longer advice than the 1,400 to 1,800 tokens typical of lighter workloads. Accuracy gaps among the configurations fell within noise at this sample size, so test on your own tasks.

*How do you check the choice?* Read `output_tokens` on each `advisor_message` entry in the response's `usage.iterations`. It shows how near that call came to the cap.